**Thinking text must be replayed exactly**

Shortening a long thinking block, summarizing it, or re-wrapping its lines before saving makes it unusable on the next Claude API request. Under preserved thinking, an application sends earlier `thinking` blocks back with the conversation, and their text has to be identical, down to the byte, to the original response. Keep any trimming or reformatting step away from the stored copy. A request carrying altered text receives a distinct 400 saying "cannot be modified", known as `thinking_modified`.